# Worked example: porting a support-ticket router to Claude Fable 5.2

A Messages API service assigns each support ticket to a queue. Its current request relies on four techniques:

```text
tool choice:        {type: "tool", name: "route_ticket"}
tool definition:    strict: true
sampling:           temperature and top_p are set
assistant prefill:  "Queue:"
```

The target model is `claude-fable-5-2`, and everything below applies equally to `claude-mythos-5-2`.

**Step 1: tool choice.** Naming a tool forces a call, and Claude Fable 5.2 returns a 400 error for that. Swapping in `{type: "any"}` doesn't help, because it is rejected too. The router moves to `{type: "auto"}`, the default. The other supported value is `{type: "none"}`.

**Step 2: prefill.** Starting the assistant's message for it ("Queue:") also returns a 400 error. The developer deletes the prefill and states the expected format in the system prompt.

**Step 3: sampling.** The request drops `temperature` and `top_p`, and it doesn't add `top_k`. Certain values of these three parameters return a 400 error, so they are left out.

**Step 4: strict tool use.** This step depends on the organization. In one that uses customer-managed encryption keys (CMEK), structured outputs aren't available for Claude Fable 5.2 or Claude Mythos 5.2. That rules out `strict: true` and also JSON outputs through `output_config.format`. There, the developer removes both and validates the output in application code.

The result in a CMEK organization:

```text
tool choice:        {type: "auto"}
tool definition:    no strict setting; validated in code
sampling:           omitted
system prompt:      "Call route_ticket with the queue for this ticket."
```

All four restrictions also hold on Claude Fable 5.1.